`zoom-general`, the cross-product reference skill in the partner-built Zoom plugin for Claude, includes a guardrail on the topology of Zoom's MCP endpoints, the endpoints through which AI agents reach Zoom tools. It says: "Do not design per-tenant custom MCP endpoint provisioning; Zoom MCP endpoints are shared at instance/cluster level." The rule is one of several listed under the skill's "API vs MCP Routing Matrix (Hard Stop)" in the `anthropics/knowledge-work-plugins` repository.